# Design Note: Who Recovers from an Auto Mode Denial, Claude or You?

Claude Code's auto mode depends on a classifier review before approving an action. When the review is absent or doesn't match the action, recovery often proceeds without you. Three cases show where your involvement starts.

**No verdict from the server.** A `gave no verdict` denial carries guidance for Claude on whether a single retry is worthwhile. Claude Code also paces retries: before some of these denials it waits, so the next attempt doesn't arrive at once. In an interactive session, the spinner displays `Auto mode check unavailable` and a countdown. You can wait it out or interrupt the turn with `Esc`.

**Input changed after review.** When a hook or mod alters a call after the server has reviewed it, the call is denied, and Claude can resubmit each denied call for a fresh review. Respond to any permission prompt that opens. Anything more is needed only when Claude's reply says auto mode couldn't check the call. Then either switch to Manual mode and approve it yourself, or have the responsible hook or mod turned off, by you or your administrator. It may have changed that call or an earlier one in the same response. `/hooks` helps locate a hook, and `/plugin` lists active mods in a terminal session. Afterward, ask Claude to retry the call.

**Conversation too long.** A `was not reviewed and did not run` denial announces a compaction attempt. If the attempt fails, later uncheckable actions get `gave no verdict (the conversation is too long for the check)` or `Auto mode classifier transcript exceeded context window`. Either one is your cue to run `/compact` and to restore auto-compact if you had disabled it.